A new graduate building her first design comparison thinks it is pointless to write down that lighter parts are preferable, since everyone knows it. The Claude for Manufacturing plugin's trade-study-report skill disagrees. Every criterion has a direction: lower is better for mass, cost, lead time and defect rate, and higher is better for stiffness, first-pass yield and demonstrated margin. The skill tells Claude to state the direction explicitly, per criterion and even for the obvious ones, before computing a single weighted total. Its example wording reads: "Mass: lower is better, so a 0.351 kg variant scores higher than a 0.418 kg one on this criterion. Confirmed against the matrix header before computing totals." Each of her criteria gets a plain statement like that before the totals are calculated.